`ttft_ms` and `ttft_stream_ms` are optional latency fields found only on the success arm of `SDKResultMessage`, the final result message in the TypeScript Agent SDK. `ttft_ms` is time to first token in milliseconds, measured when the first complete assistant message arrives. `ttft_stream_ms` counts milliseconds until the first `message_start` stream event, the point where the response stream opens. It is the lower of the two, and the gap between them is time spent streaming the first message.